**How do Admin API storage statuses map to the Claude Console labels?**

*The API says `available` for my S3 bucket, but I see no such word in the Console.*

The Console calls that state **Ready**. For an Amazon S3 bucket used as customer-owned storage with Enterprise Frontier Safeguards (beta), each Admin API `status.type` value corresponds to a Console label:

| `status.type` | Console label | State of the bucket |
| --- | --- | --- |
| `pending_configuration` | Needs setup | It is registered but hasn't been activated. |
| `available` | Ready | It is activated, with no workspace using it. |
| `active` | Active | One or more workspaces are set to use it. |
| `draining` | Draining | One or more workspaces used it earlier, and none does now. |

Keep a `draining` bucket, along with Anthropic's access to it.